A contract tester has finished exploring a checkout page and wants to move her TestDino session to "under review." She is unsure whether to type the stage the way it is displayed or in some standard spelling.

Both are accepted. In TestDino's session tools, the `state` parameter takes either the display form or the canonical form of a state. The testdino-sessions skill, from the TestDino plugin in anthropics/claude-plugins-community, adds a preference: canonical lowercase values are safest.

Her request matches one of the skill's own examples, "update session state to under review," and it is carried out with `update_session`. The display form is allowed for `state`, but when there is a choice between the two, the canonical lowercase value is the one that the skill calls safest.